**One-shot prompting with images**

One-shot prompting with images means giving Claude an example image together with its correct analysis before asking it to analyze the target image. It is one of the techniques for Claude's vision capabilities taught in the Claude Academy course "Claude with Amazon Bedrock". In the course's example, a photo labeled as containing 11 marbles came first and the target photo came second. Claude then replied correctly, "I count 12 marbles in this image".